A hobbyist loads Zoom's video library from the CDN and writes his own code in a `<script type="module">`. Sometimes his code runs before the library exists.

This is a race condition: with the Zoom Video SDK for Web loaded from the CDN, the SDK may not be ready when the module runs. The Zoom plugin's video-sdk/web skill (Anthropic's knowledge-work-plugins repository) polls every 100 ms for the `WebVideoSDK` global, with a default timeout of 10000 ms, and rejects with 'SDK failed to load' if the timeout passes.

```javascript
function waitForSDK(timeout = 10000) {
  return new Promise((resolve, reject) => {
    if (typeof WebVideoSDK !== 'undefined') {
      resolve();
      return;
    }
    const start = Date.now();
    const check = setInterval(() => {
      if (typeof WebVideoSDK !== 'undefined') {
        clearInterval(check);
        resolve();
      } else if (Date.now() - start > timeout) {
        clearInterval(check);
        reject(new Error('SDK failed to load'));
      }
    }, 100);
  });
}

await waitForSDK();
const ZoomVideo = WebVideoSDK.default;
```